Routine notifications keep getting flagged as dangerous, and an IT help desk lead wants to know how long a filter repair should take. At Doppel, according to Anthropic's case study, a detection fix can now be created and tested within hours, where it once took days, weeks or months, and fixes reach production in daily releases. The speed comes from Doppel's self-healing loop, a system that learns from real-world email threats. For gaps in how Doppel understands a threat, Claude diagnoses the miss and proposes a detection change, a separate Claude validator checks that it generalizes, and a person gives final sign-off. In one case, routine Google Workspace notifications were being flagged as malicious, and the patch was ready within hours of the initial miss with no action required from the customer.